**`listen_addr`, `tls.cert_file` and `tls.key_file`**

These three fields define the listener of the MCP tunnel proxy on Claude Platform (research preview), and none has a default. `listen_addr` is the address and port to listen on. `tls.cert_file` is the path to the server TLS certificate, and `tls.key_file` is the path to the server TLS private key. A fourth field, `routes`, which maps subdomains or full hostnames to upstream URLs, is required as well.